# Design note: modeling the create response for organization webhook endpoints

Our admin tool registers organization webhook endpoints, the HTTPS URLs to which Anthropic delivers events for the organization. It calls the Claude API beta operation `POST /v1/organizations/webhooks` with the header `anthropic-beta: webhooks-2026-10-07`. This note records how we handle the `BetaNewOrganizationWebhookEndpoint` object that comes back.

## Fields

| Field | Content |
|---|---|
| `id` | ID of the endpoint |
| `url` | HTTPS address for deliveries |
| `enabled_events` | Event types delivered |
| `name`, `description` | Short label and notes |
| `state` | `"enabled"` or `"disabled"` |
| `disabled_reason` | Why Anthropic disabled the endpoint automatically |
| `signing_secret` | Secret with prefix `whsec_` |
| `created_at`, `updated_at` | RFC 3339 date-times for creation and last change |

## Decisions

**Persist the secret first.** Anthropic signs deliveries to the endpoint with `signing_secret`, and no read will return it afterward. The tool writes it to storage before doing anything else. The way to replace it is to regenerate the signing secret.

**Treat empty strings as "not given."** When the create request omits `name` or `description`, the returned object holds `""` in that field. The interface falls back to showing `url` when `name` is empty.

**Drive the status badge from `state`.** This field, typed `BetaOrganizationWebhookEndpointState`, is what says whether deliveries are being sent.

**Use `disabled_reason` only as a detail.** It is `""` for an enabled endpoint and also for one that we disabled ourselves. The tool displays it only when it contains text, which indicates an automatic disable by Anthropic.